# Questions and answers: running a thinking-enabled, streaming agent with the advisor tool

These questions concern the advisor tool, a beta Messages API feature through which an executor model gets guidance from an advisor model.

**I sent `tool_choice: {"type": "tool", "name": "advisor"}` and got a `400 invalid_request_error`. Why?**
There are two causes specific to forcing the call. Either the executor model doesn't accept forced tool use, or the request uses manual extended thinking, `thinking: {type: "enabled"}`, where adaptive thinking would be needed.

**Forcing isn't available to me. What now?**
Ask for the call in a prompt. Opus executors have dedicated prompting guidance for raising advisor call rates. Other executors can be given the mid-conversation nudge, a reminder sent as a user message. The executor may still skip the advisor, so track the real frequency.

**My stream went silent. Has it hung?**
If the last block to close was a `server_tool_use` block named `advisor`, the advisor is running, and it doesn't stream. Expect only SSE `ping` events at roughly 30-second intervals, or possibly none for a quick call.

**Why do I get no deltas for the advice?**
None are sent. The whole `advisor_tool_result` is inside one `content_block_start` event. Executor output then resumes, and a `message_delta` event brings `usage.iterations` with the advisor's counts.

**Does my model's thinking default affect advisor caching?**
It can, when thinking is on and `clear_thinking` isn't configured. Haiku models through Claude Haiku 4.5, Sonnet models older than Claude Sonnet 4.6 and Opus models older than Claude Opus 4.5 default to `keep: {type: "thinking_turns", value: 1}`, which leads to advisor-side cache misses. Claude Haiku 5.5, Claude Sonnet 4.6 and later Sonnet models, Claude Opus 4.5 and later Opus models, and the Claude Fable and Claude Mythos models retain every turn. Setting `keep: "all"` keeps the cache stable.